An invoice-processing service validates every Claude API response against a strict list of known keys. One morning its logs show an unexpected key with an empty value, on calls that never asked for any cache troubleshooting data.

That key is `diagnostics`, the response field for cache diagnostics. Since September 23, 2026, every response from `POST /v1/messages` includes it. Its value is `null` when the request did not include the `diagnostics` object:

```json
"diagnostics": null
```

The change arrived in two steps. From September 18, 2026, requests sending the `cache-diagnosis-2026-04-07` beta header always got the field back; before that date it was omitted when the request had no `diagnostics` object. The September 23 change extended this to all Messages responses.

The invoice service should accept the key and test whether its value is `null`, since checking for the key's presence no longer shows whether a request opted in.